A reader who wants the key findings of a study quickly gets them in a 3-4 sentence Executive Summary, placed just after the study name, the method (interviews, survey or usability test), the participant count, the date range and the researcher. The report then moves through Key Themes, Insights → Opportunities, User Segments Identified, Recommendations, Questions for Further Research and Methodology Notes. This Markdown layout is the output template of the `/research-synthesis` skill in the Design plugin of Anthropic's anthropics/knowledge-work-plugins repository.